The `managed_agents/` folder of the anthropics/claude-cookbooks repository holds Anthropic's official cookbooks for Claude Managed Agents, according to the example bank of the launch-your-agent skill (collected 2026-06-14). They are Python notebooks, rendered on platform.claude.com/cookbook. Alongside the notebooks are example data, a `utilities.py` file with helpers such as `stream_until_end_turn`, and these integration subfolders:

```
slack/
sentry/
linear/
cma-mcp/
self_hosted_sandboxes/
```